`self-hosted-files-2026-12-09` is the beta that clients send for the Files API on self-hosted Claude Managed Agents 0.20.0, and an older release can refuse it. Dropping it is the last of several steps taken before redeploying that older release, while 0.20.0 still runs:

1. Stop giving agents work.
2. Let sessions finish.
3. Download the outputs that are needed, since the older release can't serve them.
4. Have clients stop sending the beta.